# Questions and Answers: Comparing and Assessing Competitors in `/competitive-brief`

These answers describe the competitive-brief skill in the marketing plugin of Anthropic's knowledge-work-plugins GitHub repository.

**Will my company appear in the side-by-side messaging table?**
Only if you provided your positioning context. The skill tells Claude to include the user's company in the Messaging Comparison Matrix on that condition.

**What does that matrix compare?**
Its rows are five dimensions: primary tagline, target buyer, key differentiator, tone/voice and core value proposition.

**Does the skill go deeper on value propositions than one table row?**
Yes. Its Value Proposition Comparison documents four items per competitor. They are the Promise of what the customer will achieve, the Evidence used to prove it (data, testimonials, demos), the Mechanism by which the product delivers it (the "how it works"), and the Uniqueness, or what the competitor claims only it can do.

**How is a competitor's messaging judged strong or vulnerable?**
Five criteria apply. Clarity tests whether a first-time visitor can understand what the company does in 5 seconds. Differentiation separates distinct positioning from generic. Proof checks that evidence backs the claims. Consistency looks across channels. Resonance asks whether real customer pain points are addressed.

**Is content judged by the same criteria?**
No. The Content Quality Assessment has its own five: depth (surface-level or comprehensive), freshness (regularly updated or stale), engagement (comments, shares, links), production value (text-only or multimedia) and thought leadership (original insights or rehashed content).